**Getting the raw page text out of a Claude API fetch**

*I want to log the article that Claude's `web_fetch` tool retrieved. I assumed `content` on the result was a plain string. It isn't?*

It is an object with two more levels inside. The `web_fetch_tool_result` block has a `tool_use_id` pointing to the `server_tool_use` call that requested the page (those IDs start with `srvtoolu_`). Its `content` has type `web_fetch_result` and holds the `url` plus a nested `document`. When the fetched page is a text article, the document's `source` is plain text and the words sit in `data`:

```json
{
  "type": "web_fetch_tool_result",
  "tool_use_id": "srvtoolu_01HxbWnMRmbWyMfUtJKC45rA",
  "content": {
    "type": "web_fetch_result",
    "url": "https://example.com/article",
    "content": {
      "type": "document",
      "source": {
        "type": "text",
        "media_type": "text/plain",
        "data": "Full text content of the article..."
      }
    }
  }
}
```

From the block, the path is `content.content.source.data`.